**Q: How do I get Claude Code artifacts to match our brand? Is there a config schema?**

No schema is required. Record your design tokens, meaning the named color, typography, and spacing values that your design system reuses, where Claude can find them. The project's CLAUDE.md or a theme file in the repository both work. For example:

```markdown
## Design system

- Colors: primary #1a4d8f, accent #f59e0b, surface #f8fafc
- Typography: Inter for body, JetBrains Mono for code
- Spacing: 8px scale, 6px border radius
```

That heading and layout are only a sample. Any clear list of colors, fonts, and spacing does the job, and it keeps the artifact pages that Claude Code publishes to claude.ai consistent with your product's branding.